"Ability to modify workflow files" was one of the features planned in the Claude Code GitHub Action roadmap on the way to `v1.0`. It would let Claude update GitHub Actions workflows and other CI configuration files, where CI stands for continuous integration. The entry appears without strikethrough in the ROADMAP.md file of anthropics/claude-code-action, a plan that Anthropic described as subject to change.